# Code review: a labeled multi-select field in an MCP elicitation form

**Context.** A Model Context Protocol (MCP) server, version 2026-07-28, sends an `elicitation/create` form so that the user can pick one or two colors from a labeled list. The author submitted this field:

```json
{
  "type": "array",
  "title": "Color Selection",
  "oneOf": [
    { "const": "#FF0000", "title": "Red" },
    { "const": "#00FF00", "title": "Green" },
    { "const": "#0000FF", "title": "Blue" }
  ],
  "default": ["Red", "Green"]
}
```

**Comment 1: the options are in the wrong place.** A top-level `oneOf` belongs to `TitledSingleSelectEnumSchema`, which is for one value. Several values with display titles need `TitledMultiSelectEnumSchema`, whose required `items` object contains an `anyOf` array of `{ const, title }` options. This draft has no `items` at all.

**Comment 2: the default lists labels.** In a titled option such as `{ "const": "#FF0000", "title": "Red" }`, the value is `const`, and `title` is what gets displayed. MCP's examples fill `default` with `const` values, so the hex codes belong there.

**Comment 3: the one-or-two rule is missing.** The optional `minItems` gives the fewest items to select and the optional `maxItems` gives the most. Set them to 1 and 2.

**Revised field:**

```json
{
  "type": "array",
  "title": "Color Selection",
  "description": "Choose your favorite colors",
  "minItems": 1,
  "maxItems": 2,
  "items": {
    "anyOf": [
      { "const": "#FF0000", "title": "Red" },
      { "const": "#00FF00", "title": "Green" },
      { "const": "#0000FF", "title": "Blue" }
    ]
  },
  "default": ["#FF0000", "#00FF00"]
}
```

Only `type` and `items` are mandatory here. The schema marks `title`, `description`, `minItems`, `maxItems` and `default` as optional.